A subtitle-translation service discards a Claude response that `max_tokens` cut off in the middle of a tool call. Moments later a slow glossary job finishes, and the code is about to append a fresh `user` message for it.

With async tools on the Claude Messages API, a slow call gets a `tool_result` with `status: "running"` first and another result later. When a response is left out of `messages`, whether truncated like this one or empty, the last `user` message sent is still the end of the conversation. The glossary result goes into that same message.

One limit applies: a message can contain only one result for each call. The code has to look at what the message already holds for the glossary call, then add, replace, merge or hold back the new result accordingly. The message's other blocks stay as they are, including any answer to a `wait` call.